Daniel added a print statement to his approval function so he could watch everything his agent does. The output has gaps: the agent clearly read several files in the project folder, yet none of those reads were printed.

This is expected in the Claude Agent SDK. The `canUseTool` callback (`can_use_tool` in Python) is not the first check a tool call meets. The permission evaluation flow looks at deny rules, the permission mode and allow rules before it, so one of those earlier steps can allow or deny a call and the callback never runs. File reads inside the working directories are an example of calls that go ahead without it.

To check such calls, Daniel should register a `PreToolUse` hook, which can allow, deny or modify them. The callback remains the place where a user decides on calls that no earlier step has settled.